# Decision guide: making a large Claude API job finish sooner

Use these questions for a job made of many tasks, such as classifying a large set of documents with the Claude API.

**1. Is anyone waiting on the results?**
If nobody is, latency optimization is the wrong workflow. Turn to cost optimization (the `cost-optimize` workflow) and Batch Processing. If the job has to finish sooner, continue. Where one codebase has both an interactive path and a nightly job, profile and report them separately, because one blended number misleads.

**2. Are the tasks independent of each other?**
Independent tasks can run concurrently. Several items can also be packed into each request. Rate limits become the bound once the job is parallelized, and packing changes what the model reads, so a packed version has to pass the project's eval.

**3. Does one agent work through independent subtasks in sequence?**
Give those subtasks to subagents that run side by side, and choose a model and an effort setting for each one separately. Cost can rise for two reasons: each subagent reads its own context, and requests sent together don't share a prompt cache.

**4. Is the model larger than the task needs?**
Sweep model choice and effort together on the eval. Judge the result by time per completed task, since a faster model isn't automatically a faster task. Plan for a switch of models as a migration.

| Situation | Lever | Main caution |
|---|---|---|
| Nobody waiting | `cost-optimize`, Batch Processing | Not a latency problem |
| Independent tasks | Concurrency, several items per request | Rate limits; changed input |
| Sequential subtasks | Side-by-side subagents | Higher cost; no shared cache |
| Oversized model | Model and effort sweep | Migration work |